Deadlines, semester handoffs and client communications each have a set location in Anthropic's plugin for law school clinics. A case's communication log is found under its case ID, handoff memos are grouped by term with a summary plus a file for every case, and the operational deadline ledger is a single YAML file:

```
client-comms/[case-id]/log.md
handoffs/[YYYY-term]/_summary.md
handoffs/[YYYY-term]/[case-id].md
deadlines.yaml
```

All four paths are relative to `legal-clinic/`, the folder of the Claude for Law School Clinics plugin in the claude-for-legal repository.